A fintech's engineering-metrics warehouse already holds two tables pulled from Claude's Compliance API: group members and sessions. A data engineer has to write the join between them and wonders which column identifies the person.

On the member side it is always `user_id`, returned by List Compliance Group Members (which requires the `read:compliance_user_data` scope). On the session side the field depends on the kind of session:

| Session object | Field to match against `user_id` |
| --- | --- |
| Local session | `user.id` |
| User-owned remote session | `user.id` |
| Agent-owned remote session | `started_by_user.id` |

The third row has a gap. An agent-owned remote session carries a human's ID in `started_by_user.id` only when one is recorded, so some of those sessions cannot be tied to any group member this way. The engineer should keep such rows in an "unattributed" bucket, because an inner join would drop them.